**Does the Zoom UI Toolkit work with React 19?**

Not according to the Zoom plugin's pre-built video UI guide in Anthropic's knowledge-work-plugins repository. Its list of common gotchas says the Zoom Video SDK UI Toolkit needs React 18 specifically, and it rules out both React 17 and React 19. The guide's install steps pin that version and label it a required peer dependency:

```bash
npm install @zoom/videosdk-zoom-ui-toolkit
npm install react@18 react-dom@18  # Required peer dependency
```

If a project is on 17 or 19, the React version is a mismatch to resolve before adopting the toolkit.